**Decision guide: which Archive Workspace request fits your platform?**

Archiving a Workspace is always a POST to a path ending in `/v1/organizations/workspaces/{workspace_id}/archive`, where the string `workspace_id` is the single path parameter. The `anthropic-version` header is optional, though all three requests below send it. Host and authentication depend on the platform.

**Calling the Claude API directly.** Use `api.anthropic.com` and a bearer API key, with an empty body.

```bash
curl https://api.anthropic.com/v1/organizations/workspaces/$WORKSPACE_ID/archive \
    -X POST \
    -H 'Content-Length: 0' \
    -H 'anthropic-version: 2026-10-21' \
    -H "Authorization: Bearer $ANTHROPIC_API_KEY"
```

**Using Claude Platform on AWS.** The host contains the AWS region, the request is signed with AWS SigV4 (AWS's request signing scheme), and two extra headers carry the session token and a workspace ID.

```bash
curl https://aws-external-anthropic.$AWS_REGION.api.aws/v1/organizations/workspaces/$WORKSPACE_ID/archive \
    -X POST \
    -H 'anthropic-version: 2026-10-21' \
    --aws-sigv4 "aws:amz:$AWS_REGION:aws-external-anthropic" \
    --user "$AWS_ACCESS_KEY_ID:$AWS_SECRET_ACCESS_KEY" \
    -H "x-amz-security-token: $AWS_SESSION_TOKEN" \
    -H "anthropic-workspace-id: $ANTHROPIC_AWS_WORKSPACE_ID"
```

**Using Google Cloud (Anthropic managed).** The host is `claude.googleapis.com`, the path is prefixed with the Google Cloud project, and the bearer token is a gcloud application-default access token.

```bash
curl https://claude.googleapis.com/v1/projects/$ANTHROPIC_GOOGLE_CLOUD_PROJECT/locations/global/claudeOrganization/invoke/v1/organizations/workspaces/$WORKSPACE_ID/archive \
    -X POST \
    -H 'Content-Length: 0' \
    -H 'anthropic-version: 2026-10-21' \
    -H "Authorization: Bearer $(gcloud auth application-default print-access-token)"
```

An API key therefore points to the first form, AWS credentials to the second, and a gcloud login to the third. Of the three, only the AWS request leaves out `Content-Length: 0`.